**Q: Just deployed my first scheduled job that copies Security posture activities from the Compliance API into our SIEM. It exits cleanly, but how can I tell it's actually correct?**

A clean exit proves little, since an empty `data` array is a valid response. Create a real change and watch two outcomes.

First, have someone attest to a security control, meaning they record a statement about one recommended setting or practice. Run your Activity Feed read loop against `GET /v1/compliance/activities` until it stores the new `org_security_control_attestation_updated` activity. It may take several runs, because these activities can become queryable later than the usual 1-minute indexing lag.

Second, run the loop again. The activity must not be stored a second time. A duplicate in your security information and event management (SIEM) system points to the deduplication on `id`, which overlapping runs require.